The API keys page in the Claude Console, `platform.claude.com/keys/api-keys`, is where you stop a Developer API key that you think has leaked. **Delete** ends the key permanently. **Disable** turns it off in a way that **Re-enable** can reverse, with one exception: no key can be re-enabled while **Allow creating new API keys**, an organization-wide setting that an organization admin controls, is turned off.